**`permissions.defaultMode` values `auto` and `bypassPermissions` in Claude Code**

`permissions.defaultMode` sets Claude Code's default permission mode, but two of its values, `auto` and `bypassPermissions`, don't take effect from project or local settings. Set them in user settings (`~/.claude/settings.json`) or managed settings instead. For a single session, pass the `--permission-mode` flag. Before v2.1.257, `bypassPermissions` took effect from any file.